**`keybindingFlavor` and word-editing keys in Claude Code**

`keybindingFlavor` stopped having any effect in Claude Code 2.1.261, released on September 4, 2026. In that version the prompt's word-editing keys were changed to match Bash. Ctrl+W deletes back to whitespace. Alt+F and Alt+D stop at the end of a word. Punctuation separates words.